**Briefing: Claude Managed Agents changes of August 19, 2026**

On August 19, 2026, Anthropic published an entry in the Claude changelog titled "Choose which websites a Claude Managed Agents agent can read." The entry is listed for the API account type, and its summary line reads: "Set allowed or blocked domains on an agent's web search and web fetch tools." It covers three areas of Claude Managed Agents.

**Web access.** A developer can now decide what an agent reads on the web. The control is a pair of parameters, `allowed_domains` and `blocked_domains`, and either one can be set on the agent's `web_search` and `web_fetch` tools. The code example that accompanies the changelog entry puts `allowed_domains` on `web_search` and `blocked_domains` on `web_fetch`.

**Memory in self-hosted sandboxes.** According to the same entry, sessions that run in a self-hosted sandbox can attach memory stores too.

**Session review.** The entry also describes the session viewer in the Console, which is where a developer goes to see where a session's time and money went. The viewer offers three things for that purpose:

- a timeline minimap,
- a transcript grouped by model request, and
- an Inspector panel.

The first area gives the entry its title. The memory store support and the session viewer appear in the body of the same announcement.